An 80% cut in email writing time and a drop of almost 40% in prospecting time were reported by two users of the same sales platform. The first figure came from Dan Vovan of FLO EV Charging, who credited the email creation tool, and the second from Conner Eagleton of Qualytics, who credited the AI prospecting tools. Both tools belong to Apollo, and both statements appear in the customer story Anthropic published about Apollo's use of Claude.